# How to subscribe Claude Code to an MCP event

Some Model Context Protocol (MCP) servers offer events, such as a finished build. Claude Code v2.1.345 or later can subscribe to one so that Claude begins working when it arrives. MCP events are in public beta and may change.

**Before you start.** Subscribe only to events from servers you trust. Other people can write text into an event to steer Claude (prompt injection), and Claude can act on it with your current permissions while you are away. You need a claude.ai sign-in on Pro, Max, or Ultra, a local interactive terminal session with Code Mode off, a model that supports auto mode, feature-flag fetching on, and no LLM gateway. Some permission modes, such as `bypassPermissions` and `dontAsk`, block subscribing.

1. Add the server yourself, for example with `claude mcp add` or in `.mcp.json`. It must be an HTTP or stdio server on protocol revision 2026-07-28. claude.ai connectors aren't supported yet.
2. Launch Claude Code with events turned on. On macOS, Linux, or WSL:

   ```bash
   CLAUDE_CODE_EXPERIMENTAL_MCP_EVENTS=1 claude
   ```

   In Windows PowerShell:

   ```powershell
   $env:CLAUDE_CODE_EXPERIMENTAL_MCP_EVENTS = "1"
   claude
   ```
3. Ask Claude which MCP events it can subscribe to. If it has no tool for events although every requirement is met, also set `CLAUDE_CODE_EXPERIMENTAL_CODE_MODE` to `0` and start a new session.
4. Name the event, as in `Subscribe to build.finished for the main branch`, and approve the permission prompt.

**Stopping.** Ask Claude to stop the subscription, or run `/tasks`, select it, and press `x`. Running `/clear` or exiting Claude Code ends it too. After 20 responses with no message from you, Claude stops responding to events until you send one.